**Onboarding memo: you now own the finance bundle of Agent Skills**

Welcome to the role. Agent Skills are directories of instructions and files, each built around a `SKILL.md`, that support a workflow in Claude. We group them by organizational role into bundles so that each user's active set of Skills stays focused.

**What belongs in your bundle.** Finance covers report generation, data validation and audit preparation. The test for admission is relevance to the finance team's daily workflows, and a bundle holds only Skills that meet it. For comparison, the sales bundle handles CRM operations, pipeline reporting and proposal generation, and the engineering bundle handles code review, deployment workflows and incident response. If an analyst asks you to add the incident response Skill because it might be handy someday, decline, since it is not part of daily finance work.

**What you record.** Each Skill has an entry in our internal registry, and every entry answers five questions:

- Which workflow does the Skill support? (purpose)
- Which team or individual maintains it? (owner)
- Which version is deployed now? (version)
- Which MCP servers, packages or external services does it require? (dependencies)
- When was it last evaluated, and with what results? (evaluation status)

New Skills also follow the naming convention used across the whole organization, so finance should not invent its own.

**Where your users work.** Some analysts use claude.ai, while the reporting service calls the Claude API. Custom Skills do not sync across surfaces. Uploading the data validation Skill to the API does not make it available on claude.ai or in Claude Code, and the reverse also holds. Plan a separate upload and separate management for each surface that finance uses.